**`claude plugin validate` passed, so my `.lsp.json` must be correct, right? The language server still does nothing.**

A passing validation tells you nothing about that file. An invalid `.lsp.json`, the file where a Claude Code plugin declares language servers, still gets through `claude plugin validate`. To test it, load the plugin in Claude Code, run `/plugin`, and open the **Errors** tab. If any entry is invalid, you'll find:

```text
Invalid LSP server config for ".lsp.json"
```

Claude Code then skips the file, so one bad entry also takes out the valid servers declared beside it. Check that server names are at the top level with no wrapper object, and that each `extensionToLanguage` has at least one extension beginning with `.`.